**Setup tokens after a successful run**

Setup tokens obtained for a Claude Enterprise MCP tunnel install are revoked once setup passes. First complete whatever install or procedure setup interrupted. An Owner (Owner or Primary Owner) then revokes each one under **Setup tokens**, skipping those already revoked, and Helm users delete any `tunnel-setup` Secret. Checking the tunnel's certificate authorities (CAs) follows immediately, unless setup added a CA or the originating procedure will serve a new certificate; in those cases, wait until that certificate is served. Research preview tunnels need release 3.0.0 or later.